**To cut round trips I want 10,000 activities per Compliance API request, and I plan to pick apart the cursor to see how far along I am. Any objections?**

Two. First, the `limit` parameter on Anthropic's Compliance API Activity Feed tops out at 5,000 per page, so `limit=5000` is the most you can ask for in a single call. Anything larger has to be spread over several pages.

Second, cursor values, the markers you carry from one response into the next request, are opaque strings that you must not parse. Store a cursor exactly as you received it and send it back unchanged. To tell whether to keep fetching, look at `has_more` in the response. Both rules apply equally to time-window polling and cursor-driven reads.